Markifact's Keyword Research MCP, which the Keyword Research by Markifact plugin for Claude relies on, pulls five kinds of keyword data: search volume, CPC (cost per click), difficulty, intent and keyword ideas. Per the plugin's marketplace listing, it draws these from Google Ads Keyword Planner, Microsoft Ads, Semrush, Ahrefs or DataForSEO.